# Self-test with answers: predicting the result of a Claude Tag update

Each question concerns the Claude Tag API, a beta API for Claude Enterprise organizations that changes Claude's settings on Slack channels and workspaces. Code is in Python.

**1. A workspace has instructions, and one of its channels has its own. Which does Claude use in that channel?**
Both. A channel's instructions are added to the workspace's. This makes instructions the exception, since other workspace settings apply only in channels that haven't set their own.

**2. What does this call leave behind?**

```python
channel = client.beta.organization.claude_tag.slack_channels.update(
    "slch_011CZkZmRt4vNq8sHbYw2KdX",
    settings={"instructions": None},
)
```

The channel's own instructions are cleared, and only the inherited ones apply. The response has no instructions.

**3. The workspace still has instructions. Why aren't they in that response?**
The returned channel carries the settings that it stores and omits those that it inherits.

**4. The call above doesn't mention `enabled`. What happens to it?**
It keeps its value. Leaving a setting out preserves it, sending a value changes it, and sending `null` restores inheritance.

**5. One request clears a channel's instructions and also its stored reply mode, which sets how Claude takes part in the channel. What is the status code?**
The request returns `400`, because clearing a stored reply mode is refused.

**6. After that `400`, were the instructions at least cleared?**
No. When the API rejects one setting for a channel or workspace, it stores none of them. Remove the reply mode from the request and send the instructions change again.